While reviewing a colleague's pull request, Oyelaran notices a request that checks whether their organization has the Compliance API on. It sends a version header, and he wonders whether the header is mandatory and what value belongs there.

The call is the Claude API's Get Compliance Settings endpoint, `GET /v1/organizations/compliance_settings`, which retrieves the organization's Compliance Settings. It accepts a header named `anthropic-version`, whose value is a string, and that header is optional. Anthropic's example requests for this endpoint, both the standard one and the one for Claude Platform on AWS, send `2026-10-21`:

```bash
curl https://api.anthropic.com/v1/organizations/compliance_settings \
    -H 'anthropic-version: 2026-10-21' \
    -H "Authorization: Bearer $ANTHROPIC_API_KEY"
```

Oyelaran can approve the header as written if it matches this form, while noting that the endpoint does not require it.